List the actions an agent will take before issuing a GitHub token for Claude Managed Agents (beta), then grant only what those actions require. A fine-grained personal access token is the kind to use, and one with broad access to the GitHub account should be avoided. Reading or creating issues calls for `public_repo`, or `repo` when the repository is private. Opening pull requests requires `repo`, and so does cloning a private repository.